**Long reasoning on simple requests, despite the prompt**

An app's usage data shows high `thinking_tokens` counts on easy questions, even though its prompt asks for minimal reasoning. If the model is Claude Fable 5.2, Claude Sonnet 5.5 or Claude Haiku 5.5, that result is unsurprising, because on those versions prompts are not a dependable way to shrink adaptive thinking (the reasoning whose length Claude picks for each request). Rewording is the wrong lever there. The fix is a lower effort level, the calibrated setting that steers how much Claude thinks.